`relaunchEnforcementHours`, set in a Claude apps gateway policy's `desktop` block, shortens the default 24 hours that an open Claude Desktop waits before showing its restart dialog for a changed policy. A value of `0` brings up the dialog as soon as Claude Desktop finds the change. The key needs Claude Code v2.1.260 or later on the gateway server and Claude Desktop 1.40609.0 or later on members' machines.

```yaml
managed:
  policies:
    - match: {}
      desktop:
        relaunchEnforcementHours: 0
```